A site foreman has agreed a renovation plan in conversation with Claude. He now needs a new project in Wrike, jobs under way for his crew, a changed deadline on existing work and a floor plan attached for reference. He wonders whether Claude can write into Wrike or only read from it.

The Wrike plugin for Claude lists tools for creating and changing Wrike items, including these four:

- `create_project_folder_item`, for a project or folder
- `create_task_item`, for a task
- `update_items`, for changes to items
- `add_attachments_to_item`, for attachments on an item

These fit the plugin's stated purpose in its marketplace listing, which says it turns chats into projects, tasks and timelines and lets users assign owners and set due dates. The four are among 24 tools shown at claude.com/marketplace/plugins/wrike.